**Remote Control turned off after signing out in VS Code**

*Question:* I signed out of Claude Code in VS Code for a minute, signed back in, and now Remote Control is off in the chats I had open. I thought it stayed on regardless. How do I get it back?

*Answer:* That stopped being the case in Claude Code 2.1.348, released December 15, 2026. Signing out in VS Code was changed to also turn off Remote Control in open chats. After you have signed in again, turn it back on with this command:

```
/remote-control
```

Expect to repeat that step whenever you sign out in VS Code while chats with Remote Control are open.